Inconsistencies in something Claude has written can be caught and fixed on a later pass. The developer feeds the earlier output back in a new prompt, with a request that Claude check what it said or elaborate on it. Reusing outputs as inputs in this way is called iterative refinement, and it is among the advanced techniques against hallucination, meaning false or context-contradicting output.